Checks, the runs in which risk detection reviews sessions in self-hosted Claude Managed Agents, come in two kinds. The first check covers a fixed stretch of history, namely sessions from the last 28 days. The daily check follows and works incrementally, reviewing sessions that are new or have changed since the last check. Both kinds call Claude Haiku 5.5 for their reviews.